`thinking.display` controls whether a Claude API response includes readable thinking. On Claude Fable 5 and Claude Mythos 5 it defaults to `"omitted"`, the same default as Claude Opus 4.8, Claude Opus 4.7, and Claude Mythos Preview. Readable thinking summaries are returned when the `thinking` parameter includes this setting:

```
display: "summarized"
```

The raw chain of thought is never returned. In multi-turn conversations on the same model, thinking blocks must be passed back unchanged.